A hobbyist running the Minecraft workshop in SOLO mode finds that the tunnel to his setup has stopped responding.

The `/cwc-fix` command for Agent Battle, the Claude Managed Agents workshop in anthropics/cwc-workshops, has a branch for an unreachable tunnel in SOLO mode. Removing the tunnel's log file and running setup re-mints the tunnel. A second deletion is required as well:

```bash
rm -f /tmp/cf-tunnel-8888.log && ./setup.sh
rm -f .agent_cache.json
```

The second line matters because the new tunnel has a different public hostname. The agent's MCP URL, the address the cloud agent uses for its tools, moves with that hostname, so the cached agent file has to go too.